**Network admin here. We enforce Tenant Restrictions through our TLS-intercepting proxy. What changes once a Claude Enterprise MCP tunnel goes in?**

Two items need your attention. Leave `api.anthropic.com` under interception; it must not be added to any exemption. Then check the Tenant Restrictions list and make sure it includes the organization that owns the tunnel. Both items hold no matter which interception option you chose for the tunnel stack, whether that is exempting the tunnel client or inspecting all connections. If you exempt the tunnel client, the exemption names only `elm.relay.anthropic.com` and `maple.relay.anthropic.com`, and it should apply only to the tunnel stack's egress addresses so that Tenant Restrictions still cover other machines.